A nightly script at a used-bookshop has `claude-opus-5-6` assign each title to shelf A, B or C. Whenever the reply isn't one of those letters, the script repeats the identical call, without asking why the check failed.

The `stop_reason` field of the Messages API response separates the cases. A value of `refusal` means that Claude declined to respond, and the request can be retried on another model, as the Refusals and fallback page describes. Such responses also include a `stop_details` object that identifies the policy category behind the refusal.

A value of `max_tokens` calls for a higher limit and a new attempt. For anything else, `end_turn` included, the script has two options: send the request again or report the failure, for instance by flagging the title for a staff member to shelve.